A `?` character where invalid Unicode stood is a deliberate trade in Python handlers for `str_replace`, the replacement command of the Claude API's text editor tool (`str_replace_based_edit_tool`). The alternative is worse: if the write fails, the file ends up with no contents at all. To get the substitution, open the file in `"w"` mode with UTF-8 encoding and pass `errors="replace"`. In this snippet, `new_content` holds the edited text.

```python
with open(file_path, "w", encoding="utf-8", errors="replace") as f:
    f.write(new_content)
```